**Do I write JSON Schema by hand for Go tools?**

*Q: I was about to type out a JSON Schema for my weather tool's input. With the Claude Go SDK's tool runner, is there a less tedious way?*

You can skip the handwritten schema. With the beta tool runner in the Anthropic Go SDK, a tool's input schema is generated automatically from `jsonschema` tags on a Go struct:

```go
type GetWeatherInput struct {
    City string `json:"city" jsonschema:"required,description=The city name"`
}
```

The `json` tag names the field `city`. The `jsonschema` tag marks it as required and supplies the description "The city name". Use this struct as the input type of the handler you pass to `toolrunner.NewBetaToolFromJSONSchema`, and the schema is derived from its tags.